`"thinking.type.enabled"` with `"budget_tokens"` is the route to extended thinking on Claude Mythos Preview, according to the 400 error that the Claude API returns when a request to that model sets the thinking type to `"disabled"`. The same message states the default: thinking runs in adaptive mode when the request does not specify it. Neither option turns thinking off, because Claude Mythos Preview always thinks. A developer who wanted thinking off should leave out `thinking` and lower effort.